**The Console tab in the MCP Inspector web client**

The Console tab displays the `stderr` output of the connected stdio server process. Most stdio MCP servers write their own diagnostics to `stderr`, so this tab is where those messages appear in the MCP Inspector's graphical web client. It accompanies the Protocol tab (the JSON-RPC transcript) and the Network tab (the HTTP layer for SSE and Streamable HTTP servers). Console shows its content as sent, and its entries can be cleared or exported.